**Q: A code reviewer flagged my README because the links for Claude Opus 5.5 and Claude Sonnet 5.5 don't look alike. She thinks one is a typo. Is she right?**

Not if your links match these two, because the difference is real:

- Claude Opus 5.5 System Card: https://www.anthropic.com/claude-opus-5-5-system-card
- Claude Sonnet 5.5 System Card: https://www.anthropic.com/document/claude-sonnet-5-5-system-card

Each model has its own system card, which is Anthropic's detailed documentation of that model. The Claude Sonnet 5.5 address puts `/document/` between the domain and the card name. The Claude Opus 5.5 address goes straight from the domain to the card name. Keep both links in the README, and leave them in their different forms instead of editing one to match the other.